**Q: Can I test my MCP tunnel first and register the CA cert later? Would traffic just go unencrypted in the meantime?**

No unencrypted phase exists, and no connection happens either. With MCP tunnels on Claude Platform (research preview on the Claude API), Anthropic holds off connecting to a tunnel until a CA (certificate authority) certificate has been registered. That rule is why payloads are always encrypted as they cross Cloudflare's network, which carries the tunnel transport. Register the CA before you test. With programmatic access, the tunnel stack generates and registers the certificate automatically. With manual authentication, you register the CA in the Claude Console and supply a server certificate that it signed.